Marcus is a cloud engineer at a logistics firm. His team has its own key management service, and he has been asked to set up a configuration entry for an outside key in the company's Anthropic organization from a script.

The entry he needs is called an external key config, and Anthropic's beta Organization API creates one through Create External Key:

```
POST /v1/organizations/external_keys
```

The new config is owned by the caller's organization, so the organization that Marcus calls as is the one it will belong to. The path has no ID in it, because the request makes a new config instead of addressing an existing one. Afterward, `GET /v1/organizations/external_keys` lists the external key configs in his organization, and a validate endpoint can check a config against the customer's KMS.